A hiking-trip planner written in Python asks Claude to look up the weather. Its weather function always needs a place and accepts only two temperature units. The developer wants a complete request that enforces both rules.

Strict tool use on the Claude API does this through `"strict": True`, shown here with the Python SDK and `claude-opus-5-6`:

```python
client = anthropic.Anthropic()

response = client.messages.create(
    model="claude-opus-5-6",
    max_tokens=1024,
    messages=[{"role": "user", "content": "What's the weather like in San Francisco?"}],
    tools=[{
        "name": "get_weather",
        "description": "Get the current weather in a given location",
        "strict": True,
        "input_schema": {
            "type": "object",
            "properties": {
                "location": {"type": "string"},
                "unit": {"type": "string", "enum": ["celsius", "fahrenheit"]},
            },
            "required": ["location"],
            "additionalProperties": False,
        },
    }],
)
print(response.content)
```

The schema lists `location` as required, limits `unit` to two values and disallows extra properties. When the stop reason is `tool_use`, the tool input follows that schema.